**The `anthropic-version` header on List Review Cases**

`anthropic-version` is an optional string header on List Review Cases (`GET /v1/compliance/review/cases`), the beta endpoint that lists Anthropic's compliance review cases about flagged messages. The example curl calls for this endpoint send the value `2026-10-21`. That value is the same on all three platforms: the Claude API, Claude Platform on AWS, and Google Cloud (Anthropic managed).

```bash
-H 'anthropic-version: 2026-10-21'
```